A compliance lawyer at a regional bank has learned that one of her company's written policies falls short of a new rule. She wants suggested wording on paper before she meets the colleague who owns that policy.

The `/policy-redraft` skill is built for this step. It belongs to the Regulatory Counsel plugin (`regulatory-legal`) in Anthropic's GitHub repository anthropics/claude-for-legal. Given a gap, meaning a shortfall between a rule and a policy, found by `/regulatory-legal:gaps` or `/regulatory-legal:policy-diff`, it produces a proposed marked-up redraft intended to close that gap.

What she receives is a first draft for internal review. It is not meant for direct application to approved policy documents, so she brings it to the policy owner as a proposal, and the approved text stays as it is in the meantime.